**Reviewing group consumption in Claude Enterprise**

Group consumption reviews on Claude Enterprise should happen weekly during the initial rollout and monthly afterward. Time at limit on the Usage page shows when a group consistently approaches its limit. Before raising that limit, an admin should investigate, either with a smart report scoped to the group, which shows what the spend is producing, or with a short survey sent to the group. The right response might be a lower effort cap or clearer model guidance. If the report shows high-value work, the limit should go up, because members at their limit are often top adopters.